**The ID token for signing in with Claude: `iss`, `aud`, `iat`, `exp`**

The ID token in signing in with Claude, a beta service on Claude Platform, is a signed JWT, and an app validates it before using any claim. Its `iss` claim is `https://identity.anthropic.com/users`, and `aud` is the app's client ID. `iat` and `exp` give the issue and expiry times, with expiry coming 10 minutes after issue. An ID token obtained from a refresh has fewer claims than one from a sign-in.